**Design note: read two region lists when a system uses both the Messages API and Claude Managed Agents on Amazon Bedrock**

Claude Managed Agents runs on Amazon Bedrock through its own endpoint, with its own client, setup and permission policy defaults. The Messages API region table for `bedrock-mantle` says nothing about it, and neither does the list of features unsupported on `bedrock-mantle`. A design that uses both products must check each one's regions.

Two Messages API categories are worth crossing with the 14 Managed Agents regions.

**Regions marked "In-region only"** support direct single-region routing with no inference profile (the Amazon Bedrock mechanism for multi-region routing within a geography). Six of the seven also have Managed Agents: `ap-northeast-1` (Tokyo), `eu-north-1` (Stockholm), `eu-west-1` (Ireland), `us-east-1` (N. Virginia), `us-east-2` (Ohio) and `us-west-2` (Oregon). The exception is `ap-southeast-4` (Melbourne).

**Global-only regions** offer just the global endpoint type for the Messages API. Four of the ten have Managed Agents: `ap-northeast-2` (Seoul), `ap-south-1` (Mumbai), `ap-southeast-1` (Singapore) and `sa-east-1` (São Paulo). The six without it are `af-south-1` (Cape Town), `ap-south-2` (Hyderabad), `ap-southeast-3` (Jakarta), `ca-west-1` (Calgary), `il-central-1` (Tel Aviv) and `me-central-1` (UAE).

That accounts for ten Managed Agents regions. The remaining four are `ap-southeast-2`, `ca-central-1`, `eu-central-1` and `eu-west-2`.

Melbourne and Seoul show that neither list predicts the other. Melbourne has three Messages API endpoint types and no Managed Agents, while Seoul has one endpoint type and Managed Agents.